**Deferring part of a multi-tool response from Claude**

Claude asks for a quick order lookup and a report that needs minutes, both custom tools, in the same response. Your application can finish the lookup, mark the report as still running, and return both results in one user message:

```json
{
  "role": "user",
  "content": [
    {
      "type": "tool_result",
      "tool_use_id": "toolu_01",
      "content": "Order 88 has shipped."
    },
    {
      "type": "tool_result",
      "tool_use_id": "toolu_02",
      "content": "Started report job 7. It is still running.",
      "status": "running"
    }
  ]
}
```

The report's outcome follows later as a second result for `toolu_02`. Any request whose `messages` contain that running result must declare the wait tool, and the model must support async calls. Until the report ends, Claude can call a risky tool such as a payment, so enforce approvals in your own code. This Claude API pattern is parallel tool use combined with async tools.